`maxAgeMs` sets a replay floor of `now − maxAgeMs` in the MCP Events extension (SEP-3415, Final, created 2026-10-05), and servers can honor it in three ways. If the upstream offers time-addressed reads, such as Gmail `after:`, Slack `oldest=` or Kafka `offsetsForTimes`, the server SHOULD seek directly. Other servers MAY replay from `cursor` and drop events whose `timestamp` is older than the floor. Where that scan would be prohibitively expensive, they MAY reset to now and return `truncated: true`, which produces the same outcome for the client.